While a comic book lettering tool rebuilds its log pipeline, the team considers switching off Anthropic's audit export for a month. The lead hesitates: would views by Anthropic staff during that month vanish from history?

They would not. On Claude Platform, Access Transparency treats recording and reading separately. Anthropic keeps recording events about human access to covered content whether the Compliance API is on or off. Turning the Compliance API off removes only the organization's ability to read them.

During the rebuild, nobody on the team can fetch `anthropic_access` activities. Once the Compliance API is turned back on, the Activity Feed returns the events recorded in the gap. The new pipeline can pick up that month by filtering on `activity_types[]=anthropic_access` and bounding the range with `created_at.gte` and `created_at.lt`.